What happens when an agent uses up the money allotted to its Claude Managed Agents session? Provided the session was created with a budget, it pauses instead of overspending. The gate sits in front of each model request: the platform looks at whether list cost consumed so far has hit the cap, and a thread that would make a request at that point is paused. Nothing is shut down. The session moves to idle, and the `stop_reason` explaining the pause is `budget_reached`.